**I tried to open the Claude Science desktop app and couldn't get in. Is it down?**

This isn't an outage. The standalone Claude Science desktop app has closed, and Claude Science is now part of Claude. The cutoff depended on your plan: access to the standalone app ended on December 16, 2026, and Enterprise had until January 8, 2027. After those dates, the place to use Claude Science is Claude itself rather than the separate desktop application. Losing access to the old app doesn't delete your saved work, which you can add to Claude at claude.ai/move-claude-science.